**How do I check Claude's work in the Claude Desktop Code tab without just trusting what it says in chat?**

A Code tab session gives you several direct views of the result. You can review the diffs and comment on them, then watch the resulting pull request (PR) as it goes through CI.

For a running app, the Browser pane shows a preview while Claude verifies its own changes, and you can open external sites alongside that preview. If the project is an iOS app, the iOS Simulator pane lets you watch Claude run and test it.